A task can be taught to Claude by showing it. The person carries out the steps in the browser and talks through them aloud, and Claude observes the screen and hears the narration. The result is a reusable shortcut made of three parts: a starting URL, a descriptive prompt and a name. Claude in Chrome (paid plans) offers this in its classic side panel as "Record workflow", reached through the menu bar's cursor icon or by typing / in the chat bar.